**Both sign-up choices lead to the same place**

In the beta feature sign-up from your connector, **Continue with Claude** and **Use a different login** can end up behaving alike. Begin by logging out of your product and retrying, since an existing login may send both choices straight to your permission screen. Next, look at your authorization URL: Claude leaves out `idp_hint=claude` when the URL already carries an `idp_hint` value, and Anthropic support needs to hear about that. Last, review the code on your server that should read the `idp_hint` parameter.